**Q: I administer Claude Code for our organization. What controls do I have over which permission mode people start in, and can I remove auto mode altogether?**

Two settings cover this. To pin an organization-wide default permission mode, set `defaultMode` in Claude Code's managed settings. To turn auto mode off entirely, use `disableAutoMode`.

Auto mode is the permission mode in which each tool call passes through a classifier aimed at blocking irreversible, destructive, or out-of-environment actions, instead of prompting the user. Anthropic described both settings in its August 7, 2026 article on making auto mode the default, and it points admins to the auto mode docs for full configuration instructions.